**Skip this step** is a button in step 1 of the **Import from Claude** wizard in Claude Desktop on third-party (3P), offered as the alternative to **Continue**. Step 1 handles claude.ai chats and projects, so skipping it suits a user who only wants local sessions, meaning tasks and Code sessions on the machine from an earlier Claude Desktop install. Local session import is turned off if an administrator has set `allowedOrganizationUuids` under `claudeAiImport`.